Kwame, a systems administrator at a university press, posts all budget decisions in a team chat, and he wants a terminal one-liner that quietly turns down a colleague's ask for more Claude spending. The Claude Enterprise Admin API provides it for organizations on Enterprise plans with usage credits enabled; the API is in public beta. This curl call denies a pending spend limit increase request and tells Anthropic not to email the member:

```bash
curl -X POST "https://api.anthropic.com/v1/organizations/spend_limit_increase_requests/slir_01AbCdEfGhIjKlMnOpQrSt/deny" \
-H "x-api-key: $ANTHROPIC_ADMIN_KEY" \
-H "content-type: application/json" \
-d '{"suppress_notification": true}'
```

He swaps in the `slir_` ID of the actual request. The key in `ANTHROPIC_ADMIN_KEY` must have the `write:spend_limits` scope, and it should not be shared publicly or checked into source control.